**Q: I turned on context editing with `clear_tool_uses_20250919`, expecting old tool output to be cleared. The output from my async tools is still there, long after those jobs finished. Is context editing broken with async tools?**

It is working as designed. Context editing is supported with async tools in the Claude Messages API, but the `clear_tool_uses_20250919` edit leaves every async call and all of its results in place. That holds even after the call has ended, so finishing the job doesn't make its results eligible for clearing.

Results from ordinary, non-async calls can still be cleared. Keep in mind that the retained async results can hold the prompt above an `input_tokens` trigger, which leads to repeated clearing of ordinary results and repeated prompt cache invalidation.